**Naming your account when the issuer can't**

Because every account an organization holds on one authorization server sees the same issuer, that server needs another way to learn which account a Claude Managed Agents workload authorization grant (beta) is for. An identifier such as `acme-prod` supplies it: up to 256 printable ASCII characters, no spaces. It goes in the `wag` credential's "audience tenant" field, `aud_tenant` (`audTenant` for Java and PHP, `AudTenant` for C# and Go), where audience means the authorization server and tenant means your account.